`%ProgramData%\Microsoft\Windows\WER` is the folder where Windows Error Reporting (WER) stores reports for the whole machine. Windows Error Reporting keeps a report for each crash or hang, which makes the folder useful when an Office app fails during a Claude for M365 session on Windows. The folder to open for these reports is the `ReportArchive` subfolder:

```text
C:\ProgramData\Microsoft\Windows\WER\ReportArchive
```

A report may instead be in a second folder that belongs to the signed-in user.